**Can an agent on Claude Managed Agents check the quality of its own output? And what other extras are there?**

It can, through a capability called outcomes, which lets an agent grade its own work against a rubric. Claude Managed Agents, Anthropic's suite of APIs for building and deploying production agents, has three more capabilities that Anthropic lists together with outcomes: multiagent orchestration, permission policies, and webhooks.

Anthropic presents these four as additions to the main production features of the service, which are credential Vaults kept outside the sandbox, lower latency from removing sandbox overhead, persistent sessions, and a choice between Anthropic-managed and self-hosted containers.